The Anthropic SDK for PHP, developed in the GitHub repository anthropics/anthropic-sdk-php, provides access to the Claude API from PHP applications. Its documentation lives at platform.claude.com/docs/en/api/sdks/php. The repository's CONTRIBUTING.md gives one instruction for people who want that documentation changed: open an issue to suggest the change.